**I'm looking at the "Capabilities" heading in the Claude Cookbooks. I figured that's where the image and tool-calling stuff would be. Is it?**

No, those topics sit under other headings. In the Claude Cookbooks (anthropics/claude-cookbooks on GitHub), the Capabilities category covers three subjects. Classification explores techniques for classifying text and data using Claude. Retrieval augmented generation shows how to enhance Claude's responses with external knowledge. Summarization presents techniques for effective text summarization with Claude. Image work appears under Multimodal Capabilities, and tool use appears under Tool Use and Integration.